**Skipping the client-side thinking filter**

Filtering thinking blocks out of turns kept after a `compaction` summary is work that the Claude API can take over. One limit comes first: on Claude Sonnet 5.5 and Claude Haiku 5.5, the handoff requires `thinking: {"type": "adaptive"}`, and other thinking settings there leave removal to your own code. To hand it over, send the `thinking-binding-controls-2026-08-01` beta header and choose `"drop_block"` in the thinking block binding settings. The field is `PrefixMismatchBehavior` in Go and C#, `prefixMismatchBehavior` in PHP and Java, and otherwise `prefix_mismatch_behavior`.